**Diagnosing `role 'system' must precede an 'assistant' message`**

This Claude Code 400 error means the API refused the position of a system message. Two checks locate the cause. If it repeats on every turn while you use a proxy or gateway configured through `ANTHROPIC_BASE_URL`, connect without the proxy to confirm where it comes from, and report the error to whoever operates that proxy. You can also run `/clear` to start a fresh conversation. An error that returns there points to the request path and not to the saved conversation.